The lead-triage skill in Anthropic's Small Business plugin has a happy-path example whose ranked list closes with two offers to the owner. One is to draft follow-up emails for the leads the owner picks, and the other is to propose call slots for chosen leads. The prompts read:

```
Draft follow-ups for any of these? (e.g., "draft for 1 and 2")
Propose call slots? (e.g., "find times for Sarah and Marcus")
```